A digital risk analyst built with Claude was the subject of an announcement Anthropic made on August 6, 2026. The project was a co-development effort, meaning Anthropic was working on it jointly with the investment firm involved. That firm is Millennium, characterized by Anthropic as "one of the world's largest alternative investment management firms."